Zoom's OpenAPI specs have known issues that may cause errors during code generation, warns the OpenAPI reference of the partner-built Zoom plugin for Claude (anthropics/knowledge-work-plugins). It pairs four issues with workarounds. Enum type mismatches call for manually fixing integer/string enum definitions. Missing required fields are added to the generated models. Invalid syntax is handled by validating and fixing the JSON before generation. Outdated endpoints are supplemented with manual API calls for new endpoints.